Volunteers at a community radio station lean on one Claude API assistant whose system prompt holds procedures for playlist logging, studio booking, interview prep and pledge drives. A volunteer booking a studio still waits while all four sets of instructions are read.

Skills suit this case. Just as tool search keeps deferred tool definitions out of the model's context until they are loaded, skills keep instructions out until they are needed. Moving each procedure into a skill leaves fewer uncached input tokens delaying the first token of a reply.

The catch is that Claude may now spend turns fetching what it previously read inline, and the deferral can add a call or tokens elsewhere. The developer runs an eval of real volunteer requests to decide whether the skills are worth keeping, and makes the `system` edit between conversations.